A help desk tool handles both password-reset questions and tangled network faults. The developer planned to wire in two models, a quick one and a thorough one, because simple tickets cost too much and difficult ones got shallow answers.

Effort on Claude Platform offers that trade within one model. Effort controls how many tokens Claude spends on a response, exchanging depth for speed and cost. It also changes how readily and how deeply Claude uses thinking, the reasoning it does before it answers, which is billed as output tokens.

For the network faults, she raises effort because the answers are shallow. For password resets, she lowers it because routine requests cost too much or take too long. Lower effort also helps when long thinking uses all of `max_tokens` before the answer starts. If she later runs the tool on Managed Agents, effort is set on the agent's model.